The advisor tool, which lets an executor model consult a higher-intelligence advisor model mid-generation, is in beta on select models. It is eligible for zero data retention, with restrictions for Covered Models such as Claude Opus 5.6. Advisor model output is returned in the API response, and nothing is stored server-side after the response.